Next week, a developer at a privately held brewery group plans to sit down and complete Anthropic's application alone. The group's sales team uses a vendor's Claude-based account-notes tool, and the vendor asked it to apply for zero data retention or Enterprise Frontier Safeguards (EFS, in beta).

Most answers in the Verification Portal application come from other teams, so he should ask them early:

- **Himself:** a government ID and a selfie, if he hasn't verified his identity in the portal.
- **Legal:** the legal name and addresses; the registration country, number and date; and the majority owner, with any record of ownership.
- **Finance:** at least one publicly available figure with its source. Revenue, valuation, funding raised or number of employees all count.

If the group's revenue isn't public, a published employee count with its source meets the Finance item.